# A Zoom Video SDK web session from creation to teardown

The framework-integrations guide in the Zoom plugin (a partner-built Claude plugin in Anthropic's knowledge-work-plugins repository) gives a lifecycle that Zoom Video SDK web apps share whatever framework they use. The setup calls carry the comment "Always follow this order".

**Stage 1: create.** `ZoomVideo.createClient()` returns the client object.

**Stage 2: initialize.** The app awaits `client.init(...)`.

**Stage 3: join.** The app awaits `client.join(...)` to enter the session.

**Stage 4: get the stream.** `client.getMediaStream()` returns the media stream. The guide is emphatic that this call comes only after `join()`.

```typescript
const client = ZoomVideo.createClient();
await client.init(...);
await client.join(...);
const stream = client.getMediaStream(); // ONLY after join()
```

**During the session.** Video rendering is event-driven, and the guide says all frameworks should use the same listener on the `peer-video-state-change` event. Its payload supplies an `action` and a `userId`. An `action` of `'Start'` leads the app to call `stream.attachVideo` at `VideoQuality.Video_360P` and append the returned element to a container. Every other value leads to `stream.detachVideo`.

```typescript
client.on('peer-video-state-change', async ({ action, userId }) => {
  if (action === 'Start') {
    const el = await stream.attachVideo(userId, VideoQuality.Video_360P);
    container.appendChild(el);
  } else {
    await stream.detachVideo(userId);
  }
});
```

**Final stage: unmount.** When the component unmounts, the app first awaits `client.leave()` and afterwards calls `ZoomVideo.destroyClient()`.

```typescript
await client.leave();
ZoomVideo.destroyClient();
```